**Choosing the right Claude Sonnet 5.6 reference page**

Anthropic publishes three companion pages for developers who adopt Claude Sonnet 5.6 on the Claude API. Each answers a different kind of question, so the quickest way to pick one is to classify the question first.

*Is the question about an identifier, a ceiling or a cost?* Go to the model's overview at https://platform.claude.com/docs/en/models/sonnet-5-6/overview. It lists the model IDs (the strings that name the model in a request), the limits and the prices. A developer filling in a configuration file or drafting a cost estimate belongs here.

*Is the question about how the model differs from its predecessor?* Open "What's new in Claude Sonnet 5.6" at https://platform.claude.com/docs/en/models/sonnet-5-6/whats-new-sonnet-5-6. Its baseline is Claude Sonnet 5.5. A team that starts from an older model, such as Claude Sonnet 4.6, should keep that baseline in mind and use the Claude Sonnet 5.6 migration guide, which has a checklist for each starting model.

*Is the question about the wording sent to the model?* Read "Prompting Claude Sonnet 5.6" at https://platform.claude.com/docs/en/build-with-claude/prompt-engineering/prompting-claude-sonnet-5-6. That guide is specific to this model and explains what to change in your prompts.

The addresses themselves show the grouping. The overview and the what's-new page both sit under `/docs/en/models/sonnet-5-6/`, while the prompting guide is filed under `/docs/en/build-with-claude/prompt-engineering/`.